**To cut latency, can I start executing an `ask` custom tool call while my reviewer is still deciding?**

Don't. In Claude Managed Agents (beta), an `evaluated_permission` of `ask` means the decision comes before any execution. Your application approves or denies the call by sending a `user.tool_confirmation` event, and it runs the tool only if the answer was to approve. Put the tool-use event's ID in `tool_use_id`. In Python:

```python
client.beta.sessions.events.send(
    "sesn_011CZkZAtmR3yMPDzynEDxu7",
    events=[
        {
            "type": "user.tool_confirmation",
            "tool_use_id": "sevt_011CZkZbMpR8aS3Wtv5Yq2Ln",
            "result": "allow",
        },
    ],
)
```

After an approval like this one, execute the tool and send its result. If the reviewer says no, send `"result": "deny"` instead and leave the tool unexecuted.